**The result that was gone by morning**

A data analyst, Viktor, scripted a Model Context Protocol (MCP) client that starts an export at 6 p.m. and collects it at 9 a.m. One morning the server no longer had the job.

The MCP Tasks extension of SEP-2663 (created 2026-04-27) explains why. Each `Task`, the record that a client polls for deferred work, has a `ttlMs` field: a time-to-live in integer milliseconds, counted from creation. The server may discard the task once that time elapses. A value of `3600000` means one hour after `createdAt`, while `null` means unlimited.

The value MAY change over the task's lifetime, so Viktor's script rereads `ttlMs` on every poll and fetches the result before the window closes. SEP-2663 is Final and kept for the record; the current MCP specification holds the authoritative rules.